`remaining` is the only optional member of the `task_budget` object, whose other two fields are `type` and `total`. In the Claude API's beta task budgets feature (header `task-budgets-2026-03-13`), it carries the unspent part of the budget over from a prior request, and it defaults to `total` when left out.

```python
output_config={"task_budget": {"type": "tokens", "total": 64000, "remaining": 30000}}
```

Lowering it while also resending the full history is a mistake. A model such as claude-opus-5-6 then receives an under-reported budget, its countdown drops faster than it should, and it finishes earlier than the budget allows.